**Q: Some laptops migrated to the Enterprise Admin Console on an old Claude Desktop build and are missing things. Does updating fix it?**

Only partly, and on one condition. A device that migrated before Claude Desktop 5.11492.0 can be missing items. An update can bring some of them over the first time the device starts the release that added the item, or a later release, but only while the **Automatically import earlier third-party sessions** switch is on. The switch is under **Organization settings > Desktop 3P > Capabilities**, in **Claude.ai data import**.

Consider the side effect before you turn it on: the same switch also migrates the devices that haven't migrated yet. Each of those devices migrates the next time the app starts.